**The `/login` command in the Kemory Plugin**

`/login` is one of two commands in the Kemory Plugin, a Claude marketplace plugin offering persistent cross-session memory. Running it signs the user in to Kemory in the browser. The plugin's listing states that there is no CLI (command-line interface) to install and no API key to paste for this sign-in.

```
/login
```